A freelance web developer named Tomás is about to hand a booking site over to a client. He built it quickly and alone, and he worries about three things: a security hole he missed, sloppy code, and a password he may have typed straight into a file during testing.

Autofix Bot, a Claude marketplace plugin made by DeepSource Corp, is aimed at those three worries. It is a code review agent, and its listing says that it detects security vulnerabilities, code quality issues, and hardcoded secrets. A hardcoded secret is a credential, such as a password or a key, written directly into the code, which is what Tomás fears he left behind. The security hole falls under vulnerabilities and the sloppy code under quality issues. He can find DeepSource Corp's plugin at claude.com/marketplace/plugins/autofix-bot.